"Nothing was active" is the ordinary meaning of an empty result from an unlink through the Claude API, but recent history matters. If the first call to `POST /v1/user_profiles/{id}/unlink` hit a `503` and over a day has passed, a repeat can answer `200` with no entries while revoking none of the leftovers from the connections that the failed call ended. Billing access or OAuth tokens can then persist. The field to read with this caution in Linked billing (Claude Platform OAuth, beta) is `revoked_connection_ids`.